The `slab/` and `safeguards-data/slab/` paths are where new objects show up in the bucket chosen under **Sealed Safety Data storage**, the setting that decides where Anthropic sends a workspace's encrypted prompts, responses and model reasoning. In Enterprise Frontier Safeguards (beta, Claude Platform), they appear once the bucket selection takes effect. Send test requests containing no sensitive data, watch for the first new object, then hold real traffic for 10 more minutes. If another workspace already sends data to that bucket, ask your Anthropic account team first.